Grace, a technical writer, built a Claude Code shortcut that pulls files into its prompt. It points at paths on her own laptop, says nothing about files that have been deleted, and now has to cover a whole family of similarly named documents.

A slash command is a Markdown prompt file, and it includes a file's contents with `@` followed by a path. The command-development skill in Anthropic's plugin-dev plugin offers four practices for these references. Paths should be clear and explicit. They should be relative to the project, as in the skill's example:

```markdown
Compare @src/old-version.js with @src/new-version.js
```

The command should check that files exist and handle missing ones gracefully. For file patterns, the skill suggests considering the Glob tool. Grace rewrites her paths as project-relative ones, adds an instruction for absent files, and considers Glob for the similarly named group.